**Reporting that Claude Duet bought the wrong thing**

Suppose Claude Duet, paying through Stripe's Link wallet, picked another store than the one requested, or got the product, quantity, or option wrong. The user can describe the problem right in the chat, and Claude Duet forwards that report. The same holds when Claude Duet malfunctioned. The group responsible for such problems is Anthropic's Support team, which users can also contact themselves. Claude Duet is offered as a research preview to US users on Pro and Max plans.